A sales report lists several products, each with a name, a revenue figure and a unit count. A prompt to Claude can convey all of that by writing out a single entry:

```xml
<top_products>
    <product>
        <name>Product Name</name>
        <revenue>$0.00</revenue>
        <units>0</units>
    </product>
    ...
</top_products>
```

Repetition of `<product>` is signaled by the three dots. The stand-ins `Product Name`, `$0.00` and `0` show how each field should look, as `0.0%` would for a growth rate. These stand-ins are the placeholder values of an XML output template.